**Is a small Claude model with an advisor just as good as running the big model alone?**

*A colleague says it's identical quality for a fraction of the price.*

"Close to" is the accurate phrase, not "identical." The advisor tool (beta) pairs an executor, the faster and lower-cost model that does the task, with a higher-intelligence advisor that gives guidance mid-generation. You get close to advisor-solo quality, meaning the quality of the advisor model working by itself, while the bulk of token generation occurs at executor-model rates.

The gain also isn't fixed. It shrinks as the executor's own capability approaches the advisor's, so a narrow gap between the two models leaves less to gain. Results are task-dependent, and an evaluation on your own workload will show what your pairing delivers.